Giving Claude a common set of resources across several Slack workspaces or channels means grouping its connectors, domains, repositories, plugins, and instructions together and applying the group. Claude Tag calls that group a bundle. When the connector, plugin, or skill you need has not been added yet, the admin settings offer two tabs for adding it: **Claude's connectors** and **Skills and plugins**.